Sofia wrote three terse lines of instructions for an accessibility-review role, assuming they would sit on top of Claude Code's normal instructions. Her colleague runs helper sessions in separate terminal panes, and she wonders whether those lines are used the same way there.

They are not. In Claude Code's agent teams, a lead session can spawn a teammate from a subagent definition, and the definition's body (its written instructions) is applied according to display mode. For an in-process teammate, one viewed through the agent panel, Claude Code appends the body to its default system prompt as additional instructions. For a split-pane teammate, Claude Code uses the body in place of the default system prompt.

So in her colleague's setup, Sofia's three lines replace the default prompt. Agent teams are experimental and require `CLAUDE_CODE_EXPERIMENTAL_AGENT_TEAMS=1` in `settings.json` or the environment.